**Q: What's the safe way to upgrade or restart the OpenShell gateway in the claude-quickstarts openshell-policy setup?**

Treat it as a full interruption. OpenShell's Docker driver stops every sandbox when the gateway shuts down, and each worker's connection runs through the gateway. The log buffer is lost too. The audit collector records that as a gap for every sandbox it was following, and shrink, the step that removes unused access, refuses any window containing a gap. To upgrade, stop the poller, wait for workers to go idle, restart the gateway, and run these before starting the poller again:

```sh
make test
make check
make enforce-check
```